Before a friend's wedding weekend, a shopper browsing for clothes online keeps finding single shirts and trousers and cannot tell what goes together. He wants to be shown whole outfits. J.Crew's Style Advisor is built around that idea. An article dated Nov 12, 2026 on Anthropic's Claude enterprise announcements page described Style Advisor as new and said that it uses Claude to offer a more personalized way to shop online. The difference lies in what it offers: complete looks instead of individual products. The article is titled "J.Crew brings its signature approach to styling to life with Claude". For this shopper, the feature to look for when shopping online with J.Crew is Style Advisor.